Marta mentors a junior developer who says he is ready to connect users to a video session but cannot say exactly which values he already holds. She wants a short list to walk through with him. The Zoom plugin in Anthropic's knowledge-work-plugins repository has a Video SDK forum-questions reference, and one of its ask-first routing questions is which inputs the developer has. The list is:

- `sdkKey`
- `sdkSecret` (server only)
- `topic`
- `userName`
- `password`
- the signature

The "server only" note on `sdkSecret` matches the reference's rule that Zoom Video SDK signatures are generated server-side and that the secret is not shipped to clients. Marta can ask about each item in turn, and also ask where the secret currently lives.